**Q: Streamlit + Claude support bot. History shows my setup prompt and raw tool calls. How do I hide them?**

Apply two filters when you render, as Anthropic's Python customer support example does. Its history begins with two seeded messages (the task instructions and an "Understood" reply), so it slices them off with `[2:]`. Messages carrying tool use or tool result blocks hold a list as their content, so it draws only messages whose content is a string:

```python
for message in st.session_state.messages[2:]:
    # ignore tool use blocks
    if isinstance(message["content"], str):
        with st.chat_message(message["role"]):
            st.markdown(message["content"])
```

Here `st` is the imported `streamlit` module. Both filters affect display only; the hidden messages stay in `st.session_state.messages`.